**Our organization has IP allowlisting turned on. Do I need to do anything before starting self-hosted runners for Claude Code?**

Yes. Before you start anything in a Claude Code self-hosted environment (public beta on Team and Enterprise plans), add the public egress addresses of your runners and session containers to the allowlist. Runners are the processes you deploy inside your network to run cloud sessions. If you use on-demand runners, add the address of the orchestrator host that launches them. With a self-hosted Agent Proxy, add the proxy's outbound address as well.

Don't rely on the allowlist as a network control for runner or session traffic. The control to apply is default-deny egress at your own network boundary, which limits outbound traffic to the hosts you explicitly allow.